# Worked example: reading four records from the compliance activities feed

Suppose a call to the Claude API's `GET /v1/compliance/activities` returns the records below. The `actor` field and the other shared fields are trimmed, and the values are illustrative.

```json
[
  {"type": "org_claude_code_managed_settings_profile_updated",
   "profile_id": "cmsp_...", "previous_version": 3, "current_version": 4},
  {"type": "org_connector_domain_guard_updated", "enforced": true},
  {"type": "org_cowork_agent_enabled",
   "previous_value": false, "current_value": true},
  {"type": "org_cowork_browser_pane_disabled"}
]
```

The first record concerns a Claude Code managed-settings profile. Its `profile_id` is the profile's tagged ID, recognizable by the `cmsp_` prefix. The profile stood at version 3 immediately before the update and at version 4 immediately after, as `previous_version` and `current_version` show. The optional `attestations` array is absent here.

Record two is an `OrgConnectorDomainGuardUpdated` object. An Enterprise admin changed whether connectors are restricted to verified domains, and the record carries its boolean `enforced` field, here `true`.

The third, an `OrgCoworkAgentEnabled` object, says that the organization's Cowork Agent was enabled. Here `previous_value` and `current_value` are filled in, but both are optional and may be null. The counterpart type `org_cowork_agent_disabled` (`OrgCoworkAgentDisabled`) defines the same two fields.

Last comes a change to Cowork's in-app browser, the feature that lets Claude open and use websites in a browser pane during members' Cowork sessions. With `org_cowork_browser_pane_disabled`, it was turned off for the organization, so Claude can no longer open or use websites in that pane. If it were switched on again, the feed would record `org_cowork_browser_pane_enabled`.